After a developer defines tools in an OpenAI SDK request and sends it to the Claude API, the application needs to see which tools Claude asked to run. Anthropic's compatibility layer reports them in the standard OpenAI spot on the response message, with full support. In Python, given a `response` from `client.chat.completions.create(...)`, the lookup is:

```python
calls = response.choices[0].message.tool_calls
```

The field being read there is `choices[].message.tool_calls`.